Polyfilled attribute and compiler types in the Anthropic C# SDK (anthropics/anthropic-sdk-csharp), meaning local copies of types that a target framework lacks, stay `internal`. CLAUDE.md gives the reason: public copies collide with consumers' own polyfills. Not everything is polyfilled. Types that ship as netstandard2.0 packages, namely `System.Collections.Immutable` and `System.Threading.Tasks.Extensions` in the guide's examples, are referenced as packages instead of being recreated inside the SDK.